A first-year analyst at an investment bank must value a company against its peers, put the result in a pitch, and brief her boss. Normally that means hopping between windows and restating the numbers at every stage.

Anthropic used nearly this case as its illustrative example of shared context in Claude for Excel and Claude for PowerPoint, where one conversation carries across open files. In the example, a financial analyst pulls comparable company financials from an open workbook and other data sources. The analyst could then build a trading comps table (a comparison of peer companies) in Excel, drop the valuation summary into the pitch deck, and draft the email to the MD, the managing director. None of this requires switching tabs or re-explaining the dataset.

Anthropic's reasoning: "Reducing the back-and-forth across tools is the crux of getting to a finished deliverable faster."